A seed-catalog company's autonomous copy editor is moving from a developer's desk to a production server that has an identity provider. She had planned to repeat on the server exactly what she did on her own machine.

With Claude Managed Agents (beta) on the Claude API, the right way to authenticate depends on where the code runs. For local development, the recommendation is signing in with Anthropic's `ant` command-line tool:

```bash
ant auth login
```

That command opens a browser. For code running in CI, or on a server with an identity provider like hers, she should set up Workload Identity Federation instead. A Claude API key placed in the `ANTHROPIC_API_KEY` environment variable is a further option, and both the SDK and the CLI read that variable automatically.